**Q: My team keeps debating whether MCP is widely adopted enough to build on. Are there any actual numbers, or is it all talk?**

Anthropic gave figures in its July 28, 2026 announcement of the MCP 2026-07-28 spec release. It said that the Model Context Protocol (MCP) had recently surpassed 400M monthly SDK downloads, which was a 4x increase that year. In the same announcement, Anthropic said MCP had become the industry standard for connecting AI agents to applications. The 400M figure counts downloads of the software development kits per month, and both the number and the "industry standard" description are Anthropic's own statements as of that date.